**Q: I pointed my Managed Agents deployment at our self-hosted environment, and the run came back with `self_hosted_resources_unsupported_error`. What is it complaining about?**

Two settings conflict. In the Claude API's Managed Agents beta, this error type appears on a deployment run when the deployment configures resources but its environment is self-hosted and cannot mount them. Session creation fails, so the run has a null `session_id` and an `error` object with that `type` and a human-readable `message`.

The error describes the combination of configured resources and a self-hosted environment, so those are the two parts of the deployment to review. To see the affected runs, call `GET /v1/deployment_runs` with your `deployment_id` and `has_error=true`.